# Design note: one local MCP entry for Windows, macOS and Linux in Claude Desktop on 3P

**Goal.** Ship a single `managedMcpServers` entry for a local (`stdio`) server to a fleet in which not every copy of Claude Desktop on 3P has been updated.

**Mechanism.** The entry's `platformOverrides` object has three children: `win32` for Windows, `darwin` for macOS and `linux` for Linux. On the matching operating system, each setting given there takes the place of the entry's own, and anything left out falls back to the entry.

**What may be repeated.** A local entry can override `command`, `args`, `env`, `envHelper` and `envHelperArgs`. Remote and web search entries have a shorter list, `headersHelper` and `headersHelperArgs`, and they should override `headersHelper` only when the entry sets it as well.

**Decision.** The Windows values go in the entry, and the other two systems get overrides. Older app versions ignore `platformOverrides` and read only the entry's values. They and some later versions discard a local entry that has no `command` of its own, so a design with commands only inside the overrides would lose the server on those devices. This layout stays until all devices are updated.

```json
{
  "name": "tickets",
  "transport": "stdio",
  "command": "C:\\Acme\\tickets-mcp.exe",
  "args": ["--team", "support"],
  "platformOverrides": {
    "darwin": { "command": "/usr/local/bin/tickets-mcp" },
    "linux": {
      "command": "/opt/acme/tickets-mcp",
      "args": ["--team", "support", "--headless"]
    }
  }
}
```

**Consequences.** macOS inherits `args` from the entry. Linux restates the full list, since lists and maps are replaced and never merged. Each block needs careful checking, because a mistake under one operating system drops the server on all three.